A prompt for writing quiz questions might include samples that are all about dates, and Claude could absorb that accident as a pattern. Varied samples that include edge cases guard against this, provided they still resemble the real use case closely. Current Claude models (Claude 4.6 and later models and Claude Haiku 4.5 among them) also need to tell these few-shot samples apart from the directions. That separation comes from markup: an `<example>` tag around each sample and an `<examples>` tag around the set.